Encrypted prompts, responses, and model reasoning form one kind of data that Anthropic can write to a customer's bucket. Readable prompt-and-response copies form a second kind, and safety cases, notices, and the customer's replies to cases form a third. The beta product Enterprise Frontier Safeguards (EFS) names these three categories Sealed Safety Data, Transcripts, and Safety Correspondence, in that order, and its customer-owned storage feature can hold all three.